**Q: I edit history between Claude API calls and get clean 200s on one model, 400s on another. Why?**

Default enforcement of the preserved-thinking check differs by model. The check compares thinking blocks with the history that produced them, and a request field taking `drop_block` or `error` opts into enforcement. With that field unset, a request can come back with no dropped blocks and no 400 even though you edited earlier turns, so a clean response doesn't prove the history is valid.

Enforcement is on by default for the 5.6 models, Claude Fable 5.2, Claude Mythos 5.2 and, on the Claude API, Vertex and Foundry, Claude Mythos 5.1. On those, sending the beta header alone, without the field, still gets the 400.